**Q: What earns a server the Trending tag?**

Recent growth earns it. Among the beta metrics for Claude directory servers in the developer portal, the **Trending** tag marks servers that are in the top 10 by recent growth. The number whose growth is measured is the same one behind **Directory rank**: distinct Claude accounts that sent the MCP server any MCP message in the last 30 days. That count includes messages such as `initialize` and `tools/list`, plus accounts whose connection attempt never finished authenticating. So the tag follows growth in message-sending accounts rather than growth in tool calls.